**Q: We'd like to send a follow-up note to everyone who signed up for Claude Academy. Does the API tell us who they are, or only totals?**

It identifies them. In the Admin API, the scope for Claude Academy enrollments is `read:academy`. An Enterprise Admin API key holding that scope can read the enrollments, and members' email addresses are part of what it can read, so you have what you need for a mailing list.

To get such a key, go through the primary owner. Organization owners can select only Compliance API scopes, and `read:academy` isn't one of them.